# Worked example: resuming an interrupted Claude fan-out

A developer runs Anthropic's Python orchestration-mode example on the Claude API with `claude-opus-5-6` and asks for a code audit. Suppose the model, acting as orchestrator, calls the custom `Workflow` tool with twelve distinct subtask prompts, and `MAX_TOTAL_SUBTASKS`, the ceiling on prompts per call, is high enough to accept them all.

**First run.** `MAX_CONCURRENT = 10` allows at most ten subagents (nested agent loops) in flight, so two prompts wait. The PHP port would handle all twelve one after another. Every prompt goes through a journal, a local JSON file of results, and is looked up by its hash before any dispatch:

```python
key = hashlib.sha256(prompt.encode()).hexdigest()
```

The journal is empty, so nothing matches. Seven subagents finish and are recorded, and then the developer interrupts the process.

**Second run.** Assume the same twelve prompts are submitted with identical text. Seven hashes are found and their stored results come back at once. Only five subagents are started. Avoiding repeated work in this way is the journal's purpose, since restarting a fan-out of dozens of agents is expensive.

**Verification.** With the first wave complete, a second wave goes through the same subagent code. Each verifier receives one result and attempts to refute it, working the claims out again from the audited code and choosing "refuted" when unsure. The orchestrator gets each original result together with its verdict and weighs the pair.

**Variations.** Had two prompts in one wave been identical, the journal would not have been the tool for merging them, because it removes duplicates across runs and not within a wave. A developer who wants everything recomputed deletes the journal file before rerunning.